**Version and beta values for fetching a Claude Tag Bundle credential**

The values `2026-10-21` and `experimental-claude-tag-2026-10-21` appear in Anthropic's example request for retrieving one credential from a Claude Tag Bundle. The first goes in a header that takes a string, `anthropic-version`. The second goes in a header that takes an array of AnthropicBeta values, `anthropic-beta`. Each of these two headers is marked optional on the Claude API's beta Get Bundle Credential endpoint.